Teams building with AI agents face two questions in sequence: whether to use several agents at all, and then how those agents should coordinate. Anthropic addressed the first in a post on when multi-agent systems add value and when one agent is preferable. For teams that have made that call, Anthropic took up the second question on April 10, 2026, in the Claude Platform article "Multi-agent coordination patterns: Five approaches and when to use them."